An operations manager notices that colleagues on the firm's third-party (3P) Claude Desktop deployment click "Always allow" for connector tools and then forget what they approved weeks earlier. He would like approvals that don't carry over indefinitely, while still letting people approve a tool for the session they are working in.

His administrator can use `mcpPersistentAlwaysAllowEnabled`, a managed configuration key that Claude Desktop v1.24012.9 added for third-party deployments on 2026-07-24. It applies to MCP tools and lets admins disable the persistent "Always allow" approvals. Session-scoped approvals remain available, so disabling the persistent kind does not take away a user's ability to approve an MCP tool for the current session.